Code ported from the Claude API to Microsoft Foundry needs two changes to keep producing output at fast speed. First, remove `speed: "fast"` from the request, since requests on Microsoft Foundry leave `speed` out. Second, point the request at a deployment of the fast mode model. Fast mode, Claude's faster inference option, is identified on Microsoft Foundry by its own model IDs, each ending in `-fast`; the one for Claude Fable 5.2 is `claude-fable-5-2-fast`.